**Q: The privacy-legal setup wants a sample PIA. My understanding is that a typical one is fine and I don't need to dig out the best we ever wrote. Correct?**

Correct. In Part 4 of its interview, the cold-start-interview skill of Anthropic's privacy-legal plugin (claude-for-legal repository) asks for one privacy impact assessment (PIA) you're happy with, and words it this way: "Not a perfect one — a *representative* one." The purpose is for Claude to learn four things about your team's PIAs: their structure, their tone, how deep the analysis goes and what the team skips. The sample's structure then becomes the default output format for the plugin's pia-generation skill.